**Why users need both access and instructions**

For users to finish complex tasks with Claude without working out each step on their own, Anthropic's skills guide says two things combine. One is access to tools, ingredients and equipment, like a professional kitchen, and MCP, the connection between Claude and a service, supplies it. The other is step-by-step direction for making something valuable, like recipes, and skills supply that. The guide labels this comparison "the kitchen analogy".